Standards for creative work should be explicit enough that a peer could pick them up and apply them to a piece someone else made. One way to reach that point is to write out what you make, how you make it, and how you work, and then turn those descriptions into standards. Claude Academy's "AI Fluency for Creative Work" course sets this task in an exercise called the Practice Articulation Workbook.